**Planning note: a PHI workload and its four possible homes**

When a workload processes protected health information (PHI), the platform choice and the data arrangement are separate decisions. The arrangement is already settled: use HIPAA readiness. It guards PHI over its whole lifecycle with encryption, access controls and audit logging, a broader set of safeguards than zero data retention (ZDR), and it does not require immediate deletion. An organization using it for PHI does not also need ZDR. The remaining question is what each platform asks for.

On the **first-party Claude API**, two things must be in place: a signed Business Associate Agreement (BAA) and a HIPAA-enabled organization. Eligible organizations can review and execute the BAA and enable HIPAA readiness from the Claude Console, then send PHI through supported API features.

**Claude Platform on AWS** shares the data retention policy of the first-party Claude API. HIPAA readiness applies there to the eligible features the platform supports, so a feature must be both eligible and supported. ZDR is available on request.

**Claude Models on Google Cloud (Anthropic managed)** also follows the first-party retention policy, offers ZDR on request, and extends HIPAA readiness to the eligible features it supports.

**Claude in Microsoft Foundry** is an eligible service when the organization meets the HIPAA readiness requirements for Microsoft Foundry. Its terms for legacy zero data retention (Legacy ZDR) name further conditions: eligible customers only, on request, and subject to Anthropic's approval.

Amazon Bedrock and Claude Models on Google Cloud (Google managed) are partner-operated, and Anthropic's HIPAA readiness does not cover them.